**Finding out what Threads do not support in a Claude Messages API request**

To tell a client which request fields or organization settings Threads cannot work with, the Claude Messages API lists them in an array called `unsupported`. The array is optional and nullable, so it may be missing or null. Should a client meet an entry it does not recognize, Anthropic's reference directs it to drop `thread` and send the full conversation. This array sits beside the error code `"thread_unsupported_request"` in the object named `ThreadUnsupportedRequestErrorDetails`.

```json
{
  "error_code": "thread_unsupported_request",
  "unsupported": null
}
```